Vulnerability Triage is a feature of the Claude Security plugin for Claude Code that checks whether the findings in a list you already have hold up against your code. It accepts two kinds of list: a SARIF 2.1.0 file produced by another scanner, or the `CLAUDE-SECURITY-<timestamp>/` directory left by an earlier scan with the plugin. Triage a list only when it comes from an origin that you trust.